**Q: What does an MCP client do when every attempt to find the protected resource metadata fails?**

It either aborts or uses pre-configured values. That is where this branch ends in the example authorization discovery flow of the Model Context Protocol (MCP) specification, version 2026-07-28.

The client reaches this point only after three things have happened. The MCP server's 401 response gave no `resource_metadata` URL in a `WWW-Authenticate` header. The sub-path metadata, such as `/.well-known/oauth-protected-resource/mcp` for an endpoint at `/mcp`, was not found (that probe does not apply to a server at the root). The root `/.well-known/oauth-protected-resource` metadata was not found either. Protected resource metadata is the document that supplies the authorization server URL, so discovery has produced no authorization server location in this case.